**I've got a year of conversations in Claude, including a lot of recipe planning and draft essays I'd hate to lose. If I close the account, will I still be able to read them somewhere?**

Not through the account. Once a Claude account is deleted, the deletion is permanent and you no longer have access to its saved chats. The recommended way to keep your data is to export it before you delete, following the steps in the Claude Help Center article "How can I export my Claude data?"

Treat the export as something to finish first. Only after you have your data should you go to Settings > Account, click "Delete Account," and follow the prompts.